**Invoice, aggregate, or breakdown: three places for Claude Platform on AWS costs**

A finance question about Claude Platform on AWS leads to one of three tools. Invoices come under AWS Marketplace. The aggregated Claude Consumption Unit (CCU) line item appears in AWS Cost Explorer. For a split by model and workspace, open **Cost** in the Claude Console. Regional detail in the Console exists because cost, along with usage, quotas, files, batches, and Skills, rolls up by a region-bound unit, the workspace.